**Lecture notes: the life of one traced Messages API call in Java**

Follow a single Claude API request through a program that uses the Anthropic Java SDK and OpenTelemetry. Spans are the records of work in a trace, and a tracer provider produces them.

**Stage 1, build.** The provider gets a `SimpleSpanProcessor` around a `LoggingSpanExporter`, which prints every span to the console.

```java
var tracerProvider = SdkTracerProvider.builder()
    .addSpanProcessor(SimpleSpanProcessor.create(LoggingSpanExporter.create()))
    .build();
```

**Stage 2, register and connect.** The provider is registered with `OpenTelemetrySdk.builder()...buildAndRegisterGlobal()`, and the client is then created with `AnthropicOkHttpClient.fromEnv()`. Registration has to precede the first call that should be traced.

**Stage 3, call.** The request runs inside an application span made with the program's `tracer`, and it carries a conversation ID in the second argument of `client.messages().create`. The variable `params` holds the message parameters.

```java
Span span = tracer.spanBuilder("summarize_issues").startSpan();
try (Scope scope = span.makeCurrent()) {
    var message = client.messages().create(params, RequestOptions.builder()
        .openTelemetry(OpenTelemetryRequestOptions.builder().conversationId("conv_42").build())
        .build());
} finally {
    span.end();
}
```

`makeCurrent()` makes the span active for the `try` block, and the `finally` block ends it.

**Stage 4, close.** After the last call, the program runs `tracerProvider.close()`.

**Margin note on imports.** The call above draws on two packages. `RequestOptions` comes from `com.anthropic.core`, whereas `OpenTelemetryRequestOptions` comes from `com.anthropic.core.opentelemetry`, which is also the home of `OpenTelemetryOptions` and `OpenTelemetryContentMode`.